An engineering director spent weeks agreeing on a permission policy for Claude, then learned that a few staff members switch to a mode that sidesteps it when they are in a hurry. Her company uses Claude Desktop in a third-party (3P) deployment, and reminders in the team channel have not changed the habit.

Her administrator can set `disableBypassPermissionsMode`, which Claude Desktop v1.46388.1 added for 3P deployments on 2026-09-04. The setting removes bypass permissions mode from Code sessions and from Cowork tasks, so Claude always follows the configured permission policy. Because it covers both surfaces, one key addresses the developers working in Code as well as the analysts who run tasks in Cowork. With the mode removed, following the policy no longer depends on each person's choice.